**"You should know" (built-in Claude Code mod)**

"You should know" is a mod built into Claude Code, added in version 2.1.287 on October 1, 2026. A mod is a plugin's modification of deeper Claude Code behavior. In this one, a side agent watches the session and flags things that you or Claude might miss. It is meant for first-party sessions with telemetry on, and this command turns it on:

```
/plugin enable cc-plugin-you-should-know@builtin
```